Letting one new address through can cut off old ones, as a developer at a landscaping franchise notices while reviewing Helm values. The franchise's Claude Enterprise MCP tunnel needs to reach a login server outside the private address ranges, and the chart's egress policy is on.

Two lists need care. `upstream.allowed_ips` replaces the default, which is the RFC 1918 private ranges. The developer adds the narrowest range that covers the authorization server and also lists the ranges that the other servers use.

`networkPolicy.egress.mcpServers`, a top-level chart value, needs the authorization server as well when the egress policy is on. Its first entry ends the default rule that allows all pods in the release's namespace. The franchise's list is empty, so the crew-dispatch and quoting MCP servers are added in the same change.